**Q: Which SSH client does Claude Desktop use on Windows in a third-party deployment? And can we stay on the old built-in one?**

**A:** A breaking change in Claude Desktop v4.16336.0 (2026-11-03) moved third-party (3P) deployments on Windows to Microsoft OpenSSH 9.4 or newer, instead of the built-in library, for hosts that are new to the device. On PCs that keep no app data, that means every host.

You can stay on the library by setting `sshTransport` to `builtin` everywhere you manage settings. That choice isn't limited to Windows: with `builtin` set, Mac and Linux use the built-in library too.